A developer who publishes an MCP connector to the Claude directory and does nothing else should expect it to show up with a standard label. That default label is **Community**. It is one of two labels a connector listing can have, the other being **Verified**, and Anthropic's "Connector verification" guide explains what each of them means to the people who install the connector.